A café manager is exporting artwork for a new ad and has four placements to fill across feeds, short vertical video spots and a sidebar. She needs the dimensions for each without hunting through several help pages.

The ad copy reference in the ad-manager skill of Anthropic's Small Business plugin keeps a table of sizes worth having on hand:

| Placement | Size |
|---|---|
| Feed, square | 1080 x 1080 |
| Feed, portrait | 1080 x 1350 |
| Stories and Reels, TikTok | 1080 x 1920 |
| Right column and misc | 1200 x 628 |

Stories, Reels and TikTok share one vertical size, 1080 x 1920. The two feed sizes are both 1080 wide and differ in height, while the right column and miscellaneous placements use the wider 1200 x 628.